**Errors for workspace updates, images and Admin API calls in Java**

Workspace updates in the Anthropic Java SDK gained the error code `user_profile_cleared` on 2026-11-30, in version 3.15.0, which also gave the Admin API `api_key_requester_unconfirmed`. A code for oversized image dimensions, `image_dimensions_too_large`, had arrived on 2026-11-20 in version 3.12.0. Admin API write methods (version 3.7.0, 2026-11-09) and Admin API plugin methods (version 3.11.0, 2026-11-19) each received the same error, `sandbox_egress_restricted`.